# Troubleshooting: listing Managed Agents session events on Google Cloud (Anthropic managed)

List Events is the Claude Managed Agents beta endpoint that retrieves a session's events with `GET /v1/sessions/{session_id}/events`. This is the request to compare yours against on Google Cloud (Anthropic managed):

```bash
curl https://claude.googleapis.com/v1/projects/$ANTHROPIC_GOOGLE_CLOUD_PROJECT/locations/global/workspaces/$ANTHROPIC_GOOGLE_CLOUD_WORKSPACE_ID/invoke/v1/sessions/$SESSION_ID/events \
    -H 'anthropic-version: 2026-10-21' \
    -H 'anthropic-beta: managed-agents-2026-04-01' \
    -H "Authorization: Bearer $(gcloud auth application-default print-access-token)"
```

**My request was copied from a Claude API script and does not work.**
Check the URL first. The address `https://api.anthropic.com/v1/sessions/$SESSION_ID/events` belongs to the Claude API. On Google Cloud the host is `claude.googleapis.com`, and several segments precede the normal API path. In order, they are the project, the location `global`, the workspace ID and `/invoke`. The segment `/v1` therefore appears twice, once before `/projects` and once after `/invoke`.

**The URL matches, and I am unsure about the credential.**
Look at what follows `Bearer` in the `Authorization` header. Here it is a Google application-default access token, not `$ANTHROPIC_API_KEY`. The command `gcloud auth application-default print-access-token` prints the token, and the `$(...)` substitution inserts it. Keep the double quotes around that header, because a shell does not run the substitution inside single quotes.

**The call succeeds, but some events seem to be missing.**
Inspect `next_page` in the response. A string there is an opaque cursor, and it means that more results exist. Repeat the request with that exact string as the `page` query parameter, and continue until `next_page` comes back null, which signals that there are no more results. Also check for a `types[]` filter in the request, since all event types are returned only when it is omitted.